Fatima is a backend developer at a podcast studio who needs to prove to Zoom that her app is the one asking for a call's live feed. She has her app's ID and secret stored as environment variables but doesn't know what to sign. The low-level RTMS connection example in the Zoom plugin, from Anthropic's knowledge-work-plugins repository, shows the recipe. The signature is an HMAC-SHA256 digest in hex, keyed with `ZOOM_CLIENT_SECRET`. The signed text joins three values with commas: the client ID, the meeting UUID or Video SDK session ID (`idValue`), and the stream ID.

```javascript
const signature = crypto
  .createHmac('sha256', process.env.ZOOM_CLIENT_SECRET)
  .update(`${process.env.ZOOM_CLIENT_ID},${idValue},${rtms_stream_id}`)
  .digest('hex');
```

Fatima keeps that order and adds no spaces between the values.